One Go service powers two tiers of an interior-design chatbot: Claude Opus 5.6 for paid users and Claude Haiku 5.5 for free ones. A bug rewrites the system prompt mid-chat. Paid chats fail with 400 errors, while some free chats carry on.

Both tiers failed the prefix check, which verifies that `system`, `tools`, and earlier messages haven't changed since a thinking block was produced. With no behavior chosen, the result depends on the model that receives the request: Claude Opus 5.6 returns a 400 error, and Claude Haiku 5.5 might or might not.

To choose the behavior, set `thinking.block_binding.prefix_mismatch_behavior` to `"error"` or `"drop_block"` and send the beta header `thinking-binding-controls-2026-08-01`. The name is `PrefixMismatchBehavior` in Go and C#, and `prefixMismatchBehavior` in Java and PHP. The setting acts only on the request carrying it, and sending it with thinking off is a 400 error.